**Coming from Python's Claude SDK to TypeScript. What replaces `APITimeoutError`, and how do I detect a 402?**

In the TypeScript Claude SDK, a client timeout, where the SDK stopped waiting, is `APIConnectionTimeoutError`. The broader `APIConnectionError` covers every connection failure before a response arrives, client timeouts included. `APIError` is wider again: it catches error responses, those connection failures, and error events in a stream, but not a dropped stream. All three are properties of `Anthropic`.

A 402 has no dedicated class, so check for `APIError` and compare `status`. Inside a `catch (err)` block:

```typescript
if (err instanceof Anthropic.APIError && err.status === 402) {
  // billing or payment problem
}
```

Test narrower classes first, since each class also matches its subclasses.